The company newsletter guide, part of the internal-comms skill in Anthropic's anthropics/skills repository, lists "Lots of links" as an attribute that a newsletter ideally has. It mentions very relevant documents from Google Drive, prominent Slack messages posted in announce channels or by executives, and perhaps references to emails that went company-wide, all serving to highlight significant things that happened in the company.